**My Claude reply ends mid-sentence but there was no error. What happened?**

Look at the `stop_reason` field, which every successful Claude Messages API response includes to explain why generation ended. If it reads `"max_tokens"`, Claude reached the `max_tokens` limit that your own request set. The request didn't fail, but the text you received is truncated.

In the Python SDK, the check looks like this:

```python
client = anthropic.Anthropic()
response = client.messages.create(
    model="claude-opus-5-6",
    max_tokens=10,
    messages=[{"role": "user", "content": "Explain quantum physics"}],
)

if response.stop_reason == "max_tokens":
    print("Response was cut off at token limit")
```

You can make another request to continue the response, or raise `max_tokens`. Requests that enable Resumable Messages, a beta in which one turn can span several requests, follow that feature's own steps instead.